# Reference card: install commands and the first-run sequence for Claude Managed Agents

Status: Claude Managed Agents is in beta, with the beta header `managed-agents-2026-04-01`. The calls below are for the Claude API.

## Install lines for six of the SDKs

| Language | How to add the Anthropic SDK |
| --- | --- |
| C# | `dotnet add package Anthropic` |
| Go | `go get github.com/anthropics/anthropic-sdk-go/v2` |
| Java (Gradle) | `implementation("com.anthropic:anthropic-java:3.27.0")` |
| Java (Maven) | groupId `com.anthropic`, artifactId `anthropic-java`, version `3.27.0` |
| Python | `pip install anthropic` |
| Ruby | `bundle add anthropic` |
| TypeScript | `npm install @anthropic-ai/sdk` |

A few details are easy to mistype. The Go path ends in `/v2`. The C# package name starts with a capital letter, whereas the Python and Ruby names are lowercase. The TypeScript package is scoped under `@anthropic-ai`. Gradle and Maven pull the same Java artifact at the same version.

## After installing: four steps, with Python method names

1. `client.beta.agents.create` makes an agent, which defines the model, system prompt and available tools.
2. `client.beta.environments.create` makes an environment, which defines the sandbox where the agent runs.
3. `client.beta.sessions.create` starts a session, a running agent instance that references both of those objects.
4. The application opens an event stream for the session, sends a user event, and processes events as they arrive. Events are the messages exchanged between the application and the agent, including user turns, tool results and status updates.

Step 3 depends on the results of steps 1 and 2, and step 4 needs the session from step 3.